Farah, an infrastructure engineer at a film post-production house, serves Claude Desktop settings from one domain and runs her Amazon Bedrock proxy on another. The proxy address that her settings server sends out never takes hold on the editors' machines.

The cause is origin pinning in Claude Desktop on 3P (third-party inference). The key `inferenceBedrockBaseUrl`, which holds the Bedrock base URL for VPC endpoints or gateway proxies, is origin-pinned. A URL delivered by a bootstrap server (the server that hands configuration values to the app) must share the origin of `bootstrapUrl`, or Claude Desktop drops it. Farah has three ways forward. She can give the proxy the same origin as `bootstrapUrl`. She can set `bootstrapOidc`, which lifts the limit. Or she can set the value in an MDM profile, the local configuration file or the Enterprise Admin Console, where the limit does not apply.